**Q: Do I really need to hand-write JSON Schema for every custom tool in the Python Claude Agent SDK? Mine only takes a couple of numbers.**

No. The `@tool` decorator accepts a plain dict that maps argument names to Python types, such as `{"latitude": float}`, and the SDK turns it into JSON Schema for you. If you want Claude to see a description of a field, wrap the type in `Annotated` from `typing`:

```python
from typing import Annotated

schema = {
    "latitude": Annotated[float, "Latitude coordinate"],
    "longitude": Annotated[float, "Longitude coordinate"],
}
```

One limit applies: the dict form makes every key required. For optional fields, enums, ranges or nested objects, the decorator also takes a full JSON Schema dict.